`client.beta().agents()` is the beta resource for Managed Agents agents in the Anthropic Rust SDK. Its `create`, `retrieve` and `update` methods each return a `BetaManagedAgentsAgent` when awaited, and `list` returns `Page<BetaManagedAgentsAgent>`, a page of agents. Updating uses `POST` on the same path that `retrieve` reads with `GET`.

```text
create(AgentCreateParams)      POST /v1/agents
retrieve(AgentRetrieveParams)  GET  /v1/agents/{agent_id}
update(AgentUpdateParams)      POST /v1/agents/{agent_id}
list(AgentListParams)          GET  /v1/agents
```